**Glossary: identity and oversight terms around the Claude Admin API**

**Admin API.** The Claude Platform interface for managing an organization's members, workspaces, invites and API keys in code rather than by hand in the Claude Console.

**`org:admin` access token.** One of the credentials that the Admin API accepts, sent in the `authorization: Bearer` header. It is the only credential that the service-account, federation-issuer and federation-rule endpoints take, so an Admin API key won't work on them.

**Service account (`svac_...`).** An identity that doesn't belong to a person. Two kinds of credential act as one: service account keys and Workload Identity Federation tokens. The Admin API creates and manages these accounts.

**Federation issuer (`fdis_...`).** An OIDC identity provider registered through the Admin API for Workload Identity Federation (WIF). Registration says that tokens from this provider may assert workload identity for your organization.

**Federation rule (`fdrl_...`).** The mapping that connects the two previous entries. It determines which service accounts and scopes an issuer's tokens map to.

**Compliance API.** The API that retrieves audit and activity data for an organization. A Console Admin API key (prefix `sk-ant-admin...`) reaches only part of it, so compare the key types before you build on that key.

**Organization webhooks.** A feature for registering webhook endpoints. The events concern enforcement actions on your organization's user profiles.

The last two entries differ in both subject and direction. With the Compliance API, your code retrieves audit and activity data. With organization webhooks, you register an endpoint and events about enforcement actions come to it.